Song Generator is a plugin listed in the Claude marketplace, and its maker is MegaScenes. The listing shows the developer tier as Verified. That label describes the developer: Verified plugins come from developers whose identity Anthropic has verified. For Song Generator, this means that Anthropic has confirmed the identity of MegaScenes, the developer behind the plugin.